**How are the leftover risks of local MCP server installs handled?**

*Okay, so I gather the consent popup isn't perfect and people can still get fooled. Does the MCP proposal just shrug at that, or does it suggest something?*

It offers three mitigations. SEP-1024, a Final Model Context Protocol (MCP) proposal created 2025-07-22, covers clients with one-click local server installation, and it admits that user override, obfuscated commands, and faulty client implementations remain possible. To address those residual risks, it lists clear warning language in consent dialogs, a recommendation for additional security layers such as sandboxing and signatures, and ongoing security research and community awareness. SEP-1024 records the design as accepted, so the current MCP specification and its changelog are where authoritative requirements live.